While load-testing a fitness-coaching service, a Rust developer notices that the pauses between repeated Claude requests vary, and that one error response with a normally retried status got no second attempt. The status code alone doesn't explain either observation.

Response headers can. The Anthropic Rust SDK (beta) reads two of them when a call fails. The `x-should-retry` header, with the value `true` or `false`, is followed instead of the status whenever it is present, so `false` stops a retry that the status would have triggered. The `retry-after` header tells the SDK how long to wait between attempts, and without it the SDK uses a short exponential backoff.

To inspect the status and headers of a response, add `with_response()` to the call:

```rust
let response = client.messages().create(params).with_response().await?;
println!("{} {:?}", response.status(), response.headers());
```